An agency that builds email-drafting tools for dental offices bills clients for usage from a spreadsheet of rates that someone copied out months ago. The tools have since moved to a different Claude model, and the invoices no longer match actual spend.

Claude models are priced by the token, and the current per-token rates for every Claude model appear on the Claude Platform Pricing page at platform.claude.com/docs/en/about-claude/pricing. The agency should look up the exact model that each tool calls, then apply those rates to the token counts in the usage fields of its API responses.

The price of a cache read (prompt tokens served through prompt caching) differs by model, so one figure cannot be reused for all of them. Batch processing is 50% off for work that can wait up to 24 hours. When deciding between models, Anthropic advises comparing cost per completed task instead of token rates.